# Design note: confirmations and warnings added in Claude Code 2.1.334

Several changes in Claude Code 2.1.334, dated December 1, 2026, put a question or a warning in front of the user.

**Rewind in the cloud.** A cloud session in Claude Code on the web had no Undo for Rewind, and the release added a confirmation before the rewind goes ahead. Someone who rewinds often can choose "Don't show again" on that confirmation.

**Scheduled task tokens.** Claude Code on the web also began asking for confirmation in two cases involving a scheduled task's API token: regenerating it and deleting it.

**Archiving through Remote Control.** When a Remote Control session is both working and connected, archiving it from its menu was changed to ask first. The question carries a caution: the session may keep running on your computer. Archiving should therefore not be relied on as a way to stop the work.

**Runners that lag behind a model.** For self-hosted environments, the release added a warning to the environment's admin details in Claude Code on the web. It shows when some runners are too old for a model, and it gives the two facts an admin needs to act on: which model is affected, and the minimum Claude Code version.

The first three are prompts that come before an action the user has chosen. The fourth is a warning that an admin finds by opening the environment's details.